**I assumed any free-text input makes a Claude offering promptable. Is that wrong?**

Yes, because free-text input answers only one of two questions. A promptable offering on Claude Platform needs open-ended instructions and open-ended output together. Output counts as limited when end customers (your own customers) get only what your product allows, such as listings from your catalog or answers about their own bookings.

Take a shopping assistant. People ask in their own words, so the instructions are open-ended, but all they get back is your listings. The output is limited, so the offering is non-promptable. The limit counts only if your product enforces it with guardrails, and a system prompt alone doesn't qualify.